**Q: Quick check: Compliance API coverage for Claude's Microsoft 365 add-ins was only in beta as of late August 2026, right?**

Correct. Anthropic's update dated August 26, 2026 listed Compliance API coverage for the Microsoft 365 add-ins as beta, naming four of them: Excel, Word, PowerPoint, and Outlook. Coverage for Claude Science was also in beta as of that update. The Compliance API is what security and compliance teams use to see how Claude is used across their organization. The same update gave a different status to two other products, stating that coverage for Claude Cowork (desktop, web, and mobile) and Claude Code (CLI and desktop) was generally available.